**`ANTHROPIC_BASE_URL` in Claude Code**

`ANTHROPIC_BASE_URL` is the environment variable that connects Claude Code to an LLM gateway in the Anthropic Messages format. A developer sets it to the gateway's address:

```bash
export ANTHROPIC_BASE_URL=https://gateway.example.com
```

From then on, Claude Code handles the gateway as though it were the Claude API. It has no way to detect which upstream provider the gateway forwards requests to.